"Where do I upload the function?" asks an engineer at a ski resort who wants an agent to report which lifts are open. The lookup code already runs on the resort's own servers, and she assumes that Anthropic needs a copy of it.

It doesn't. In Claude Managed Agents (beta, header `managed-agents-2026-04-01`), an operation that you define yourself is a custom tool, the counterpart of a user-defined client tool in the Messages API. Claude never executes a custom tool. She specifies which operation exists and what it returns, and Claude determines when and how to call it.

During a session, Claude emits a structured request for the lift lookup. Her application receives that request, runs the function, and sends the result back to the session, where Claude uses it to continue the task.